**Test sessions after the egress rule switch**

Test sessions confirm that Claude Code self-hosted runners work under the egress rule for the self-hosted Agent Proxy (public beta). Start replacement runners from the new unit or pod template; for on-demand runners, start the orchestrator again with the proxy's address. Run one session of each kind your runners serve, from a Slack channel or claude.ai/code, that the Claude Tag bundle applies to. A bundle allows the hosts that sessions need, with a credential where a host needs a sign-in. For Slack, set the channel's environment first. Include a request that needs a bundle credential, and check that it succeeds.